**`findings`, `comment`, and `code` in a Claude Approvals classifier's `tools`**

The `tools` list in a custom classifier's `def.yml` lets a run do more. `findings` reads parts of the pull request's review threads, reports findings as new threads, and resolves or reopens its own, with a limit of 16 open threads. `comment` posts one comment of up to 5,000 characters. `code` reads files beyond the diff, read-only. Listed tools also work on pull requests from forks and outside contributors, and an author can write text that steers how a run uses them. Claude Approvals is in public beta for Team and Enterprise plans.

```yaml
tools: [findings, comment, code]
```